Full control of an AWS KMS key used with Claude stays with the customer: `arn:aws:iam::<AWS_ACCOUNT_ID>:root` is allowed `kms:*` by the statement called `AccountRootAdmin`. Anthropic's role, `arn:aws:iam::915198916910:role/anthropic-cmek-client-us`, gets narrower rights. It may call `kms:Encrypt` and `kms:Decrypt` under a condition on the Anthropic organization UUID (`AllowAnthropicCMEKCrypto`), and it may call `kms:DescribeKey` (`AllowAnthropicCMEKDescribe`). Every statement applies to `"Resource": "*"`, and the policy version is `2012-10-17`. This is the key policy for customer-managed encryption keys (CMEK) with AWS KMS.